Practical skill alone does not make collaboration with AI effective, according to one of Claude Academy's key takeaways, because people also need a fundamental shift in the way they think about working with AI. This pairing of hands-on ability with a changed outlook comes from the introductory lesson of the course "AI Fluency: Framework & Foundations".